**Reconciling the figures block in `data-consolidate`**

The figures block is the set of code-computed counts behind the data quality report of `data-consolidate`, a skill in Anthropic's Claude for Manufacturing plugin. Claude is told to reconcile the block before writing a word from it, using two checks. Exact matches plus normalized matches must equal the matched total, and the normalized total must equal the sum of the mismatch classes that make it up. The skill's stated reason is that a headline at odds with the report's own class counts is the first thing a reader finds, and it discredits every finding beside it.